**Confirming a rename from the reply**

Dmitri runs a dashboard that shows his team's agent credential stores. After each edit, he wants to refresh the row on screen and needs to know what the reply contains.

Those stores are vaults in the Claude API's Managed Agents beta, holding credentials that agents use during sessions. Update a Vault (`POST /v1/vaults/{vault_id}`) returns a `BetaManagedAgentsVault` object. The example 200 response looks like this:

```json
{
  "id": "vlt_011CZkZDLs7fYzm1hXNPeRjv",
  "archived_at": null,
  "created_at": "2026-03-15T10:00:00Z",
  "display_name": "Example vault",
  "metadata": {
    "environment": "production"
  },
  "type": "vault",
  "updated_at": "2026-03-15T10:00:00Z"
}
```

Dmitri can match the row by `id`, fill in `display_name` and `metadata`, and show `updated_at` and `created_at` as timestamps. In this example, `archived_at` is null and `type` carries the value `"vault"`.